**Worked example: a payload budget in TypeScript**

Hosts cap the text of MCP tool results, so the payload-budgeting reference of the `build-mcp-app` skill (mcp-server-dev plugin, anthropics/claude-plugins-official) advises an MCP app server to limit its own payload to about 130KB. An MCP app is a server whose tools feed interactive widgets shown in chat. Its TypeScript example applies the recommended order of full rows first, pruned columns second and truncated rows last:

```ts
const MAX = 130_000;
let out = rows;
if (JSON.stringify(out).length > MAX) {
  const keep = referencedFields(spec); // field: + datum.X refs
  out = rows.map((r) => pick(r, keep));
  if (JSON.stringify(out).length > MAX) {
    const per = JSON.stringify(out[0] ?? {}).length || 1;
    out = out.slice(0, Math.floor(MAX / per));
  }
}
```

If the serialized rows do not exceed `MAX`, they ship unchanged. Otherwise `referencedFields(spec)` collects the columns that the rendering spec uses, and `pick` keeps only those in each row. Collecting them means finding `field: "..."` keys and also `datum.X` or `datum['X']` references inside expression strings. A `calculate` transform that aliases a column exposes the alias as a `field:`, while the source column shows up only as `datum.X`. Dropping that source column leaves the widget with NaN.

Should the pruned rows still exceed `MAX`, the code takes the JSON length of the first row as an estimate of per-row size and keeps `Math.floor(MAX / per)` rows. The reference also says that a truncated payload should carry `{ truncated: N }`, which lets the widget label its data as truncated.